A penetration-testing firm, already verified through one of Anthropic's verification programs, is building a report-drafting tool. Its developer duplicates the Claude Fable 5.2 deployment list and replaces "fable" with "mythos" in each row.

The lists aren't identical. Claude Mythos 5.2, which is limited to organizations verified through Anthropic's verification programs, is available on the Claude API, Amazon Bedrock, Claude Models on Google Cloud (Anthropic managed and Google managed), and Claude in Microsoft Foundry. Claude Platform on AWS appears on the Claude Fable 5.2 list but not on the Claude Mythos 5.2 list.

The ID is `claude-mythos-5-2` on each listed platform except Amazon Bedrock. There the model is served on the `bedrock-runtime` endpoint only, through an inference profile ID such as `global.anthropic.claude-mythos-5-2`.